**Why open threads suit data questions**

What broke, why, and how it got fixed are all visible to anyone following an open Slack thread, with no summary needed. Those readers can also add what they know, and the conversation remains afterward as a historical record that can be reviewed. These benefits led Anthropic's data team to advise, on August 13, 2026, choosing threads over direct messages and shared channels as the home for a data analytics agent built on Claude Tag.